Each multipart part's file name in `files[]` sets where that file sits inside the plugin when individual files are sent to `POST /v1/organizations/plugins`, the create endpoint of the Claude Enterprise Plugins API. The manifest therefore has to be named `.claude-plugin/plugin.json`. Sent as just `plugin.json`, it is not found. When the uploading tool offers no way to set a file's path, send the whole plugin as one archive.